Before opening a pull request, a developer may want to confirm that tests cover the change, that comments still match the code and that types are well designed. The README for Anthropic's `pr-review-toolkit` plugin assigns an agent to each check. Test coverage goes to pr-test-analyzer. Added or modified comments call for comment-analyzer, and added or modified types call for type-design-analyzer. The final sweep belongs to code-reviewer, the general review agent in PR Review Toolkit.